Halfway through round nine of a twelve-round trivia pack, Claude's reply runs out of room. The pub-quiz app's developer, calling Claude Sonnet 5.5 on the Claude API, has been asking for the whole pack again and getting different questions each time.

Resumable Messages, in beta, fix this by letting one assistant turn span several requests. Exactly one beta header is required:

```
anthropic-beta: resumption-2026-10-08
```

The request carries that header, the user message, and `resumption` of type `enabled`. When the response stops at `max_tokens`, the API can pause the turn and return a resumption token. The app sends the complete blocks back with the token, and Claude picks up where it stopped.

On the Claude API, Claude Opus 4.8 and Claude 5 and later models support the feature. A short response might not get a token.